**Code review question: a teammate added logic that scans each Claude response for unanswered `server_tool_use` blocks before replying. Necessary?**

Not if the loop treats every `tool_use` response the same correct way. The Messages API needs three things each time: the response's `content` returned unchanged as an `assistant` message, a user message containing only `tool_result` blocks (one per client `tool_use` block), and the same `tools` array. A loop that does this needs no detection of a waiting server tool, because the API runs that tool itself once your results arrive.

Check two other fields during the review: the container ID goes back when a response includes a `container`, and the same `mcp_servers` go back when the waiting block is `mcp_tool_use`. Resumable Messages (beta) have separate steps for `tool_use`.